`tag_value_archived` is a project tag error in the Claude API's beta with HTTP status 400. It applies to a tag key that accepts any value except the archived values on its list, and it means the submitted value is one of those archived values. Only a project that already has the value can keep it. The fix is to use another value.

```
error_code: "tag_value_archived"
details: BetaTagValueArchivedErrorDetails
```